The founders of a comic-script writing tool are picking a model and a hosting platform. One requirement is that a declined scene gets passed to another model without their own code sending a second request.

Server-side fallback does this. It is a beta feature that uses the beta header `server-side-fallback-2026-07-01`, and it is offered on two platforms, in beta on both: the Claude API and Claude Models on Google Cloud (Anthropic managed).

The supported models, by family, are:

- Fable: `claude-fable-5`, `claude-fable-5-1`, `claude-fable-5-2`
- Mythos: `claude-mythos-5-1`, `claude-mythos-5-2`
- Opus: `claude-opus-5`, `claude-opus-5-5`, `claude-opus-5-6`
- Sonnet: `claude-sonnet-5-5`, `claude-sonnet-5-6`

With one of these models on one of those platforms, the team sends the beta header and sets `fallbacks` on the request. The response's top-level `model` then names the model that produced the returned message.